While debugging a bike shop's repair-advice chat, a developer wonders where an automatic summary of old turns would live if Claude wrote it. He has been storing his own summaries in a cache and would like to drop that code.

Threshold compaction handles the summarizing server-side. It is a beta feature of the Claude Messages API on select models, enabled by a `compact_20260112` edit in `context_management.edits` plus the beta header `compact-2026-01-12`. When input tokens hit the trigger, 150,000 by default, the API summarizes older context during the request.

The compaction results come back in the API response and are round-tripped statelessly through it. On `/v1/messages` with `context_management`, threshold compaction is eligible for zero data retention, although restrictions apply to Covered Models. It is not eligible for HIPAA.